`ListComplianceActivities` has account scope on Claude Platform on AWS. An IAM statement granting it should set `Resource: "*"`, as a workspace ARN makes no difference to this action. The action authorizes `GET /v1/compliance/activities`, the route for the organization-wide audit log known as the Activity Feed of the Compliance API. Because its name starts with `List`, it comes with any managed policy that contains the `List*` wildcard.